**Q: Need a ceiling on tool rounds. Claude SDK tool runner, Go backend plus a small PHP admin app. Option name?**

Use `MaxIterations` in Go and `maxIterations` in PHP. Both are spellings of `max_iterations`, the setting that limits how many times the beta tool runner goes around its loop of calling Claude, running tools and returning results. C# shares PHP's `maxIterations`, and Java uses `.maxIterations()`.

The cap takes effect only if you set it. Without it, the runner continues until Claude returns a message that has no tool use. With it, the loop stops at whichever comes first, the tool-free message or the limit. When iterating over the runner yourself, you can also leave early at any iteration with `break`.